**A pairing session on Amazon Bedrock attribution**

Two engineers were adding end-customer attribution to a gateway that sends Claude requests through Amazon Bedrock.

"I can't find anything on Bedrock that creates a user profile," the newer one said, meaning the registration that gives each customer a `uprof_` ID.

"Bedrock doesn't have the `/v1/user_profiles` endpoints," her colleague replied. "You create the profiles in a Claude API organization, or in an organization on Claude Platform on AWS. We have the second kind, and it works for Bedrock and for Vertex AI. If we ever serve customers through Microsoft Foundry, those profiles get created in a Claude API organization, and only deployments hosted on Anthropic qualify."

"So I create them there and start sending IDs?"

"One step comes between. Our AWS account has to be linked to that organization before any ID is sent."

She opened the request builder. "Should every Bedrock call get the ID?"

"No. Only some Bedrock models and endpoints take it, and elsewhere it can return a 400. Check each route against the list at `https://platform.claude.com/docs/en/manage-claude/user-profiles/platforms.md`. Where it is accepted, it's a top-level `user_profile_id` body field, not the `anthropic-user-profile-id` header."

An hour later her test request succeeded, and she started to close the task.

"What did that response prove?" he asked.

"That the profile ID is valid."

"It didn't. A Bedrock request can succeed without confirming that the ID matches a profile, and Vertex AI has the same trap. Trace the value you sent back to the ID we stored on the customer record when the profile was created, and confirm that the account link is in place."